**One push goes through and another gets a second look**

Marisol maintains her choir's website. Claude Code pushes her fixes to the default branch freely, and she wonders whether the branch named `gh-pages` will be treated the same way.

It will not. In auto mode, where a classifier model reviews Claude's actions instead of prompting her, pushing to any branch of the repository she works in is allowed by default, including the default branch. That allowance leaves out a non-default branch whose name marks it as a deploy or publication target, such as `production` or `gh-pages`. The classifier judges a push there on its own terms.

Three checks remain even for an allowed branch. The content of the push is still checked against the classifier's other rules. Any `permissions.deny` rule can still block push commands as written, in every permission mode. The remote's own branch protection also still applies.